# Troubleshooting: Google MCP server sign-in errors in Claude Desktop

**Applies to:** Claude Desktop on third-party inference, connected to Google's remote MCP servers (such as BigQuery or Gmail) with an OAuth client from your own Google Cloud project. The server's entry identifies that client with the **Client ID** and **Client secret** fields.

**Where to look:** The messages below are written to `main.log`, in the logs directory on the user's device.

## `client_secret is missing`

*Symptom:* The browser sign-in succeeds, and then this message appears in the log.

*Cause:* The server's entry has no **Client secret**. Google's token endpoint requires the secret even for an OAuth client of the **Desktop app** type.

*Fix:* Enter the secret that belongs to the client named in **Client ID**, and set **Authorization server** to `["https://accounts.google.com"]`.

## `invalid_client`

*Cause:* There are two possibilities. Either the secret in the entry doesn't belong to the client named in **Client ID**, or the secret was deleted in Google Cloud.

*Fix:* The same steps handle both causes.

1. In the Google Cloud Console, open **APIs & Services → Credentials**.
2. Add a new secret to the client named in **Client ID**.
3. Update **Client secret** in the server's entry with the new value.
4. Have users sign in to the server again on the **Plugins** page in Claude Desktop.

To tell the two errors apart quickly, remember that the first points to an empty secret field and the second points to a mismatched or deleted secret.